A file picker that browses the user's real disk, or a dialog that drives a native app, can come from a locally installed MCP server because the widget mechanism does not depend on the transport. Building such widgets follows the same process for local and remote servers, with the server's location as the single difference, and the build-mcp-app skill teaches it. The build-mcpb skill, also in the mcp-server-dev plugin, confirms that MCPB bundles (local servers shipped with their runtime) serve UI resources just like remote MCP apps.